An engineer at a mobile game studio runs a build-fixing agent whose sandbox lives on the studio's own servers. She moves the setup to Claude Platform on AWS, the Anthropic-operated offering, and the worker process can no longer sign in with its Console environment key.

This arrangement is a self-hosted sandbox, in beta on Claude Platform on AWS and the first-party Claude API. Console environment keys don't work on Claude Platform on AWS. The worker there authenticates with IAM/SigV4, or with an AWS-Console API key plus `AnthropicSelfHostedEnvironmentAccess`.

Two more limits on that platform affect her plan. Sessions on self-hosted environments cannot attach memory stores, so the agent's design cannot depend on one. Her monitoring script also has to stop calling the work list endpoint, which is not supported there:

```
GET /v1/environments/{id}/work
```

The other work endpoints are supported.